**When Claude Code opens with a dialog about a broken settings file**

An interactive Claude Code session may begin with a dialog that offers to let you repair a file with Claude's help, exit, or carry on without the broken settings. It appears when `~/.claude/settings.json`, `.claude/settings.json`, or `.claude/settings.local.json` cannot be accepted, either because the JSON is invalid or because the schema rejects one of its values. The dialog belongs to interactive sessions only, not to `-p` runs. Claude Code calls this report a Settings Error.